**Q: Am I right that I don't need to add my own "something else" choice to an AskUserQuestion list, and that I should stop at about four options?**

Yes on both points. AskUserQuestion, the tool that Claude Code slash commands use to ask the user multiple-choice questions, provides an "Other" option automatically, and the user can always pick it to give custom input.

On the count, the interactive-commands reference in the command-development skill (plugin-dev plugin, anthropics/claude-plugins-official) recommends 2-4 options per question. It advises against overwhelming the user with too many choices and says to group related options. A question about deployment platform, for instance, can list AWS, GCP, Azure and Local, and anyone with a different platform in mind can use "Other".